**My understanding is that the Paycor WISE Assistant plugin only fetches data into Claude, and any explaining or writing is left to me. Is that accurate?**

That understates it. The plugin's Claude marketplace listing includes a benefit titled "Turn information into understanding," under which Claude can summarize and explain available Paycor information, with reports and process guidance given as examples. Claude can also help draft or transform HR-related content. Both abilities carry a condition: summaries and explanations apply to the Paycor information that is available, and drafting or transforming is based on accessible information. An HR administrator could, for instance, ask Claude to explain a Paycor report that is available through the plugin.